"The Founder's Playbook: Building an AI-Native Startup," a guide from Anthropic, advises founders in the Idea stage, the research and validation phase before building, to work with Claude on sharpening a problem statement into a testable hypothesis. The hypothesis must state who exactly has the problem, how often, how severely, and what they currently do about it. In the guide's words, "A problem statement that can't answer those questions precisely isn't ready to validate."